Answer text and tool input fragments travel in the same event type, `content_block_delta`, but in different fields. A TypeScript program using Claude's beta tool runner with `stream: true` reads `event.delta.text` for prose and `event.delta.partial_json` for arguments, and can send either to `process.stdout.write`. This handling covers a single runner iteration at a time and belongs in the inner loop over `messageStream`.

```typescript
for await (const messageStream of runner) {
  for await (const event of messageStream) {
    if (event.type !== "content_block_delta") continue;
    if (event.delta.type === "text_delta") process.stdout.write(event.delta.text);
    if (event.delta.type === "input_json_delta") process.stdout.write(event.delta.partial_json);
  }
}
```